`SKILL.md` is the file that every custom skill directory for Claude Managed Agents (beta) contains, next to any supporting files. To create the skill, upload the directory to your workspace, either as a zip archive or as individual files. The upload goes straight to the Skills API and does not pass through the Files API. Creation returns a `skill_*` ID, which you reference when attaching the skill to an agent. Agents on Amazon Bedrock get skills from folders and do not use the Skills API.